What is the "Agents and products" page on Claude Marketplace, and how would I pay for something listed there?

That page of Claude Marketplace lists software products that are built by Anthropic's partners and powered by Claude. There are two ways to pay. The first is a Claude Marketplace purchase, in which an eligible organization puts a portion of its Anthropic commitment toward a participating partner's product; buying this way is in limited preview. The second is linked billing, in beta, in which Anthropic bills your Claude Platform organization directly for the Claude usage inside the partner's product. Linked billing works only for products that support it and only when Anthropic bills your Claude Platform organization directly.